**The skeleton that drives a background tool**

A 3D-print farm wants Claude to start slicing jobs that take minutes while the conversation carries on. The developer reaches for the SDK's tool runner, but the runner doesn't support async tools, the Claude Platform feature in which a slow call gets a running result first and its final result later. The program has to call the Messages API itself, with a model that supports async tools.

Anthropic's Python example uses a `while True` loop. Every pass sends the history, prints Claude's `text` blocks, checks `stop_reason`, and gathers the `tool_use` blocks that determine the next step:

```python
def run_loop() -> None:
    while True:
        response = client.messages.create(
            model="claude-opus-5-6",
            max_tokens=1024,
            tools=tools,
            messages=messages,
        )
        for block in response.content:
            if block.type == "text":
                print(block.text)
        if response.stop_reason not in ("tool_use", "end_turn"):
            print(f"Claude stopped early: {response.stop_reason}")
            return
        calls = [block for block in response.content if block.type == "tool_use"]
        # Handle the calls, then store the response and the results.
```